Tool, input and session content so far: those are the three factors the Claude Managed Agents server looks at when it decides a tool call's fate on its own. The decision is taken per call, not once per tool, so an earlier `write` that ran does not guarantee that a later `write` will. Each call is run, denied, or paused for approval. The permission policy that turns on this evaluation is `auto`, set explicitly as `{"type": "auto"}` in `permission_policy`.